Claude Fable 5.2 and Claude Opus 5.6 share two traits on Claude Platform: each supports all five effort levels (`low`, `medium`, `high`, `xhigh`, `max`), and each has adaptive thinking always on. Effort, the parameter that sets token spending, is therefore the main control over how deeply they think and what a request costs. Their API defaults differ. Claude Fable 5.2, intended for demanding reasoning and long-horizon agentic work, defaults to `high`. Claude Opus 5.6, intended for long-running agentic coding and knowledge work, defaults to `medium`.